Luis was given an IAM user's access key for a sandbox AWS account and wants to try Claude Code on Amazon Bedrock. He is unsure whether to store the key or only load it for the afternoon.

Running `aws configure` saves the access key to a profile in the `~/.aws` directory. Environment variables set it in the current shell only, and they also accept temporary credentials with a session token. In Bash or Zsh:

```bash
export AWS_ACCESS_KEY_ID=your-access-key-id
export AWS_SECRET_ACCESS_KEY=your-secret-access-key
export AWS_SESSION_TOKEN=your-session-token
```

`AWS_SESSION_TOKEN` is required only with temporary credentials, so Luis leaves that line out for his IAM user key.

AWS warns against using an IAM user's access keys when developing purpose-built software or working with real data. An SSO profile or AWS Management Console credentials give temporary credentials through a browser sign-in.